The real N-terminus of a binder made in E. coli depends on residue 2: the starting Met stays unless that residue is small, meaning G, A, S, C, T, P or V. A Gln or Glu at position 1 raises pyro-Glu formation, and an odd cysteine count or an unpaired Cys in the model raises scrambling and dimerisation. Expression and non-specific binding concerns are signalled by SEG-style low complexity or by at least 4 identical or same-charge residues in a row. These flags are set out in the developability reference of Anthropic's Binder Gauntlet skill (anthropics/life-sciences).